`client.beta.messages.tool_runner` (TypeScript: `client.beta.messages.toolRunner`) runs the agentic loop for Claude's beta browser toolset when the toolset instance is passed in `tools=[browser]`. Python code opens the toolset in a `with` block, and TypeScript code calls `await browser.close()` in a `finally` block. `MyBrowser` below is your subclass of `BetaAbstractBrowserToolset20260801`, and `backend` is your automation wrapper.

```python
client = Anthropic()
with MyBrowser(backend) as browser:
    runner = client.beta.messages.tool_runner(
        model="claude-opus-5-6",
        max_tokens=1024,
        tools=[browser],
        messages=[{"role": "user", "content": "Open example.com"}],
        stream=True,
        run_tools_eagerly=True,
    )
    for stream in runner:
        print(stream.get_final_message())
```